A logistics company prototypes a route-planning agent on the Claude API with Claude Opus 5.6. The agent keeps chatting with dispatchers while a long optimization job runs. The team now plans to move to Microsoft Foundry (hosted on Azure) and assumes the same model will carry over.

The prototype relies on async tools, the Messages API feature in which an application answers a slow tool call with a `status: "running"` result and delivers the outcome later. Only select Claude models support async tools, and each platform has its own list. Claude Opus 5.6 is supported on the Claude API but is absent from the lists for Microsoft Foundry (hosted on Azure) and Amazon Bedrock. Claude Platform on AWS also has a shorter list than the Claude API. The team should pick a model listed for the destination; Claude Opus 5.5 is listed on all four platforms.